No single percentage describes what cached input costs across Claude models, so a cost estimate has to be made per model. Ten percent of base input applies outside two groups. Claude Sonnet 5.5, Claude Sonnet 5.6, Claude Opus 5.5 and Claude Opus 5.6 pay half of that, 5%. Claude Mythos 5.1, Claude Fable 5.1, Claude Mythos 5.2 and Claude Fable 5.2 pay 2.5%. The line item in question is the prompt caching read.